Two separate rules keep protected health information (PHI) away from one Anthropic beta. The first concerns traffic: PHI may not be sent to any workspace that uses the offering, since the offering isn't HIPAA-eligible and sits outside the coverage of a Business Associate Agreement (BAA). The second concerns eligibility on Claude Platform, where only an organization that processes no PHI gains access by accepting the terms, BAA or no BAA. Both rules belong to Enterprise Frontier Safeguards (EFS), the Zero Data Retention offering that uses a customer-owned bucket.